Network egress permissions are the organization's network access settings, and Claude Cowork respects whatever is currently configured. Owners on Team and Enterprise plans where Chat and Cowork are separate options should review them before enabling Cowork, in **Organization settings > Capabilities** under **Code execution**. The permissions have limits: they don't apply to web fetch, web search, artifacts, or MCPs, including Claude in Chrome.